**What to hand out to members**

Wei is writing the rollout email for an accounting practice. Claude Desktop there gets its credentials through a helper script, and he hopes the same script will serve accountants using Claude in Excel.

It won't, because the Claude for Microsoft 365 add-in can't use Claude Desktop's helper script or its other sign-ins. With sign-in turned on from the Enterprise Admin Console, he gives members the credential for the organization's provider:

- **Gateway**: a gateway token
- **Foundry**: a Foundry API key
- **Vertex AI**: a Google client ID and secret
- **Bedrock**: no credential

There is one exception. Members need no token or key where Microsoft sign-in is set up and available. That option, for Foundry or a gateway, connects the add-in with the work account that's signed in to Office.